**Q: Someone sent me a document titled as an NDA, but it reads like half a commercial deal. How does Anthropic's triage-nda skill handle that?**

It classifies the document RED, the rating for significant issues. One of the RED triggers in the `triage-nda` skill, part of the legal plugin in Anthropic's knowledge-work-plugins repository, is that "the document is not actually an NDA." The skill applies this when a document contains substantive commercial terms, exclusivity, or other obligations beyond confidentiality. This trigger is enough by itself, since RED applies when one or more of the listed problems are present. A RED result means full legal review is required and the document should not be signed.